**ASM JSON, the default output of instrument-data-to-allotrope**

ASM JSON is JSON in the Allotrope Simple Model format, and it is what the `instrument-data-to-allotrope` skill in Anthropic's bio-research plugin produces by default. The format carries a full semantic structure with ontology URIs, and it validates against Allotrope schemas. The skill describes it as best for three destinations: LIMS (laboratory information management system) software that expects ASM, data lakes, and long-term archival.